**Number conventions for financial models in Anthropic's xlsx skill**

The xlsx skill specifies how numbers appear in a financial model, unless the user or the existing file dictates otherwise. Currency uses `$#,##0`, and the unit is named in the header, as in `Revenue ($mm)`. Negatives go in parentheses. Zeros render as `-`, in percentages as well. Valuation multiples use `0.0x`. Years are text, so `"2024"` and never `2,024`. The skill's example format string is:

```
$#,##0;($#,##0);-
```